**Notra: a Claude plugin for AI search visibility**

Notra is listed as a plugin in the Claude Marketplace on claude.com, where its tagline reads "Track AI search visibility" and it can be added to Claude. According to the listing, the product helps teams understand how their brand appears in AI search and lets them make improvements. Visibility in this sense concerns whether a brand shows up, and gets cited, when people ask AI assistants questions.

Notra's listing lays out the work as a sequence. A team starts by creating buyer personas, which are profiles that stand in for prospective customers. It then tests the conversations that those personas have with AI assistants. From the tests, the team sees who gets cited instead of its own brand. The last stage is to produce content and suggest backlinks, meaning links that point to a site from other sites, in order to change the outcome. The first three stages correspond to understanding how the brand appears, and the fourth corresponds to improving it.

A group of the plugin's listed tools have `geo` in their names and are called the GEO tools here. Three of them begin with `create`: `create_geo_prompt`, `create_geo_scan` and `create_geo_sequence`. Another three begin with `delete`: `delete_geo_prompt`, `delete_geo_sequence` and `delete_geo_competitor`. The seventh, `approve_geo_content_brief`, uses the verb `approve`. Between them, these names refer to five kinds of object: prompts, scans, sequences, competitors and content briefs.